**Calling Claude on Amazon Bedrock from C#**

A C# program reaches Claude on Amazon Bedrock by loading AWS credentials, failing with an `InvalidOperationException` when none are configured, and sending `Model`, `MaxTokens` and `Messages` in one request. For Claude Opus 4.6 and other models numbered 4.6 or lower, pin an SDK version that predates the `2026-10-21` API version default, which can cause a 400 error for them. Credentials come from `AnthropicBedrockCredentialsHelper.FromEnv()` and feed an `AnthropicBedrockClient`:

```csharp
using Anthropic.Bedrock;
using Anthropic.Models.Messages;

AnthropicBedrockClient client = new(
    await AnthropicBedrockCredentialsHelper.FromEnv()
    ?? throw new InvalidOperationException("AWS credentials not configured.")
);

var response = await client.Messages.Create(new MessageCreateParams
{
    Model = "global.anthropic.claude-opus-4-6-v1",
    MaxTokens = 256,
    Messages = [new() { Role = Role.User, Content = "Hello, world" }],
});
```